**Hello! First agent here, on Claude Sonnet 5.6. It thinks after some tool results and breezes past others. Is that broken, and can I slow it down?**

Nothing is broken. Thinking between tool calls, called interleaved thinking, is part of adaptive thinking, so Claude Sonnet 5.6 decides for itself when a result needs more thought. It often skips thinking when the next call is obvious, so a share of results with no reasoning after them is normal.

The case to fix is a result that should change the plan and gets rushed anyway. One remedy is to raise effort. Another is to add a line to the system prompt that asks for reflection after each tool result.